**What's the difference between `DefaultConfig` and `Configs` on the agent toolset?** IntelliSense shows both on this long-named class and I'm guessing at which to use.

In the C# SDK for Claude Managed Agents (beta), `BetaManagedAgentsAgentToolset20260401Params` describes the agent toolset. `DefaultConfig` holds defaults such as the `PermissionPolicy`, and `Configs` is a list of settings for individual tools. The finished object goes into the agent's `Tools` list:

```csharp
var toolset = new BetaManagedAgentsAgentToolset20260401Params
{
    DefaultConfig = new() { PermissionPolicy = new BetaManagedAgentsAutoPolicy() },
    Configs = [new BetaManagedAgentsWebFetchToolConfigParams { Enabled = false }],
};
var agent = await client.Beta.Agents.Create(new()
{
    Name = "Coding Assistant",
    Model = new BetaManagedAgentsModelConfigParams { ID = "claude-opus-5-6" },
    System = "You are a helpful coding assistant.",
    Tools = [toolset],
});
```

This example makes `auto` the default permission policy and uses one per-tool entry to disable web fetch.